**Question:** I'm going through the MCP example in the Claude Academy course on Claude with Google Cloud's Vertex AI, and I keep seeing "MCP Client" and "Client Session" in `mcp_client.py`. Aren't those two names for the same thing?

**Answer:** They are two separate components that both live on the client side of this Model Context Protocol (MCP) example. The Client Session is the actual connection to the MCP server, and it comes from the MCP Python SDK. The MCP Client is a custom class that you write yourself in the project, and its purpose is to make the session easier to use. So the SDK supplies the session, your class wraps it, and the session is the part that connects to the separate MCP server.